# The learning design principles behind Claude Academy

Claude Academy, Anthropic's collection of courses, tutorials, and use cases on working with AI, follows five learning design principles that Anthropic set out on August 20, 2026:

1. AI education should increase human agency.
2. Mindsets matter.
3. Safe and effective AI use extends far beyond the interactions someone has with AI.
4. Learning takes effort.
5. Once you learn to use AI, it can supercharge your learning on any topic.

The first principle determines how Claude Academy is organized. Its materials center on the problems people face at work and in life instead of simply showing products and features. They also encourage learners to keep practicing the skills they care about, to prevent skill atrophy. A collection of legal use cases, for example, teaches Claude while inviting reflection on which tasks should stay with the learner.

The second principle responds to the pace of change, which Anthropic says makes feature mastery alone insufficient for lasting fluency. Its education team moved away from stressing specific behaviors and toward durable mindsets such as "today's AI is the worst AI you'll ever use" and "verify in proportion to the stakes." Anthropic observed at the time that "describe your audience" had become less important with the newest models, because Claude would ask for that information when a high-quality output required it.

The third principle includes ethical disclosure. Learners are taught to tell colleagues, customers, and other stakeholders explicitly how AI was used in documents, analyses, or media before sharing them.

Under the fifth, Anthropic says effective AI use helps individuals and organizations upskill on virtually any topic. A learner might ask Claude for a diagram of a dense explanation, a Socratic discussion, or an interactive explainer.